The Risotto plugin for Claude provides a pair of tools aimed at Risotto's automation tools. `list_tools` lists them, and `execute_tool` runs them. Both names appear in the tool list of the plugin's Claude marketplace listing, which says users can run automation tools directly from their AI workflow.